**Async tools and the Claude tool runner**

*My manual Claude tool loop returns while an async tool is still working. I figure the SDK tool runner fixes that, right?*

It won't. The tool runner, the SDK helper that executes tools for you, doesn't support async tools, and neither does the basic manual loop. The basic loop keeps calling the Messages API only while `stop_reason` is `tool_use`, and it ends at the first response with any other value. An async tool call can still be running at that point. For example, a response can arrive with `end_turn` before the call finishes, and you are expected to send the call's result when it's ready. Build a dedicated async tool loop for these tools.